**Q: Am I right that the asset groups in the tres-recon-gaps dashboard are already expanded when the page loads?**

Yes, groups start open by default. The dashboard of the tres-recon-gaps skill, in the TRES Finance plugin for Claude Code, groups reconciliation gaps by asset, and clicking anywhere on a group's header toggles it. A chevron in the header rotates 180° when the group is open. The header also summarizes the group. It shows a purple-tinted 36×36px rounded-rectangle avatar with 2-letter initials from the asset symbol, the name, the platforms list, the row count, and the net fiat gap, which is colored blue or red according to its sign.